**Self-test: reading a managed Claude Code sandbox policy**

An organization deploys this `managed-settings.json`:

```json
{
  "sandbox": {
    "filesystem": {
      "denyRead": ["~/"],
      "allowRead": ["~/work"],
      "allowManagedReadPathsOnly": true
    }
  }
}
```

**1. What does the policy do?** It restricts what sandboxed commands can read in the home directory, opens `~/work` again, and disregards `allowRead` entries from any other settings file.

**2. A developer adds `"denyRead": ["~/**/.env"]` to user settings. Can a sandboxed command read a `.env` file under `~/work`?** No. Claude Code merges `denyRead` entries from all scopes the session loads. `allowRead` re-opens paths inside a denied or default-hidden region, but an exact or wildcard `denyRead` entry keeps its effect inside a broader `allowRead` directory.

**3. Suppose `.env` is a directory.** The wildcard entry matches it, and Claude Code also blocks reads of its contents.

**4. On Linux, the working directory is `~/scratch`, which `allowRead` does not list. Is it readable?** Yes. On Linux and WSL2, the working directory and paths granted write access remain readable when they are at or inside a `denyRead` path.

**5. When are `denyRead` entries not enforced at all?** Claude Code skips them when `sandbox.filesystem.disabled` is `true`, the state in which filesystem isolation is off.

**6. Can `allowManagedReadPathsOnly` be on when no administrator wrote that key?** Yes. If the organization sets the `allowedWorkspaceFolders` policy for Claude Desktop, Desktop turns the key on in the settings it hands to Claude Code.